**Q: I assume the full per-report checklist for tres-report-analyzer lives in a separate reference file rather than in SKILL.md itself?**

That's correct. The tres-report-analyzer skill, which belongs to the TRES Finance plugin for Claude Code and analyzes TRES Finance XLSX exports, keeps its detailed analysis checklist for each report type in `references/analysis-playbook.md`. Its SKILL.md tells Claude to read that file for the detail and itself gives the general pattern, grouped into five families: reconciliation reports, balance reports, transaction reports, cost basis reports and ERP reports. Anyone who wants the specific checklist for one report type should open the playbook file.